Platform engineer Noor has to roll a new lint config out to a dozen services, each in its own repository. She tracks progress in a spreadsheet and starts one session after another.

This is a good case for Claude Code Projects, in public beta on Pro, Max, Ultra, Team, and Enterprise plans. A project is worth creating when the work has a goal that outlasts one session and keeps producing tasks, and a single goal across many repositories qualifies.

Noor writes in the project conversation: "Bring every service up to the new lint config." Claude can run a thread, which is a separate working session, per repository, each with its own pull request. The project's Overview pane shows which pull requests are ready for review. Her plan will be used faster than with a single session.